# Decision guide: preconditions for three beta configuration tools on Claude Platform

Before assigning an automation ticket, match it to a tool and confirm that tool's entry requirement.

| Setting to change | Tool | Released (beta) | Precondition |
|---|---|---|---|
| Workspaces, service accounts, agents, vaults | Terraform provider | December 3, 2026 | Install `anthropics/anthropic` from the Terraform Registry |
| Repositories or plugins in an Access bundle | Claude Tag API endpoints | December 3, 2026 | Claude Enterprise organization and a beta header |
| Buckets or keys for Enterprise Frontier Safeguards on Google Cloud | Data controls API | November 24, 2026 | Anthropic's approval |

**Choose the Terraform provider** to manage Claude Platform resources as code. At launch, its organization resources included workspaces, service accounts, Workload Identity Federation issuers, and federation rules. Its Claude Managed Agents resources included agents, environments, vaults, and skills.

**Choose the Claude Tag API** when the ticket concerns the GitHub repositories or the plugins in an Access bundle. The endpoints read and replace them, and requests carry the `experimental-claude-tag-2026-10-21` beta header. Because the write operation is a replacement, a careful script reads the current contents before it writes.

**Choose the data controls API** when a project on Google Cloud's Agent Platform needs its Cloud Storage buckets or Cloud KMS keys set for Enterprise Frontier Safeguards (EFS). EFS is Anthropic's Zero Data Retention offering for eligible organizations that use Claude's most capable models. It launched in beta on November 23, 2026 on Claude Platform, Claude Platform on AWS, and Claude Models on Google Cloud (Anthropic managed). Setting a key or a bucket through the API requires Anthropic's approval, so this ticket has a dependency outside your team.